`hashes`, `checkpoint` and `type` make up the JSON body that the Compliance API returns for a consistency proof of the Access Transparency transparency log (beta), served at `GET /v1/compliance/transparency_log/consistency`. `hashes` is an array of base64 strings, the proof hashes in RFC 9162 order. `checkpoint` is a string holding the latest signed checkpoint, the one the proof extends to, and it carries the tree size. `type` is a string that is always `transparency_log_consistency_proof`.